After deleting a Code Artifact through Anthropic's Compliance API, the field to read for the deleted Artifact's ID is `code_artifact_id`. The deprecated `id` field always carries an identical value, and Anthropic directs callers to use `code_artifact_id` instead. Confirmation of the deletion comes from `type`, a constant set to `"code_artifact_deleted"`. All three fields belong to the response object named `ArtifactDeleteResponse`.